A release manager runs Claude Code unattended with `-p` to prepare deployments. One step should wait until a colleague signs off, which may take hours. Her current hook blocks that step outright, and she reruns the job from the start after approval arrives.

The `"defer"` permission decision fits better. Claude Code 2.1.89 added it to `PreToolUse` hooks on April 1, 2026. When her hook gives `"defer"` as its decision, the headless session pauses at that tool call. After the sign-off she continues the session:

```
claude -p --resume
```

Resuming does not approve the call by itself. It makes the hook re-evaluate, so her hook has to check at that moment whether the approval now exists. The feature was introduced for headless sessions.